**After detaching, the `id` in the response starts with `btgt_`, not `capp_`. Bug?**

*I expected my Bundle's ID back.*

That's the correct shape. What you deleted is the Bundle target, meaning one attachment of a Bundle to a Slack channel or workspace, so the confirmation identifies the target. The Claude Tag API (beta, Claude Enterprise organizations only) returns:

```json
{
  "type": "bundle_target_deleted",
  "bundle_target_id": "btgt_011CZkZpBv9yQd6wKhAr8MnU1CZkZwPd5fSj8tMxUr3ZcH",
  "id": "btgt_011CZkZpBv9yQd6wKhAr8MnU1CZkZwPd5fSj8tMxUr3ZcH"
}
```

Both `bundle_target_id` and `id` hold the deleted target's `btgt_` ID, and `type` is `bundle_target_deleted`. The Bundle itself, the named set of access with the `capp_` ID, still exists, along with any other attachments it has.